Mei, a computer science student, is building a tiny Model Context Protocol (MCP) client from raw HTTP and needs to know exactly what to send to ask a server's `get_weather` tool about Seattle.

Under the MCP Streamable HTTP transport, revision 2026-07-28, she sends a `tools/call` request as a POST to the server's MCP endpoint, here `/mcp`:

```http
POST /mcp HTTP/1.1
Host: example.com
Content-Type: application/json
Accept: application/json, text/event-stream
MCP-Protocol-Version: 2026-07-28
Mcp-Method: tools/call
Mcp-Name: get_weather

{
  "jsonrpc": "2.0",
  "id": 1,
  "method": "tools/call",
  "params": {
    "name": "get_weather",
    "arguments": {
      "location": "Seattle, WA"
    },
    "_meta": {
      "io.modelcontextprotocol/protocolVersion": "2026-07-28",
      "io.modelcontextprotocol/clientInfo": {
        "name": "ExampleClient",
        "version": "1.0.0"
      },
      "io.modelcontextprotocol/clientCapabilities": {}
    }
  }
}
```

The `Mcp-Method` header repeats the body's `method`, and `Mcp-Name` repeats `params.name`. Inside `params`, `arguments` holds the tool's inputs, while `_meta` states the protocol version, the client's name and version, and the client's capabilities. The `MCP-Protocol-Version` header must match the version in `_meta`.